**Q: I've created my coordinator agent, the environment and the file list. What ties them together into something that can actually run?**

A session does. In Claude Managed Agents (beta), you start one with `client.beta.sessions.create` in Python, pointing it at the coordinator by ID and version:

```python
session = client.beta.sessions.create(
    agent={"type": "agent", "id": coordinator.id, "version": coordinator.version},
    environment_id=env.id,
    resources=resources,
    title="Proposal: Meridian Health",
    betas=["managed-agents-2026-04-01"],
)
```

`coordinator` is the object returned by `client.beta.agents.create`, `env` comes from `client.beta.environments.create`, and `resources` lists the uploaded files with their mount paths. Only the coordinator is named here, since the specialists are already listed in its `multiagent` roster. With the session ready, send it a `user.message` event to begin the work.